A model switch invalidates all three Claude API prompt cache tiers: tools, system and messages. Caches are model-scoped, so an entry written under one model cannot serve another, and no escape hatch exists as it does for tool, system prompt or effort changes. The recommended design for agents keeps the main loop on a single model and spawns a subagent whenever a sub-task should run on a cheaper model.